When nobody watched the chat because a Claude eval hill-climb ran headless, the round-by-round results still exist on disk as a status table. A user coming back, or a session that resumes the `/claude-api hillclimb` loop, gets that table and the short account beneath it in a single screen. If the full viewer is available, the place to look is its NARRATIVE panel. If it is not, the reader opens the file that the panel would have rendered, `narrative.md`.